`autoScrollEnabled` is a Boolean Claude Code setting for fullscreen rendering, accepted in any settings file: user, project, local, or managed. At its default of `true`, the conversation follows new output down to the bottom. At `false`, the view holds the position you scrolled to while Claude goes on working, and permission prompts continue to appear below the transcript. When fullscreen rendering is on, `/config` lists the key as **Auto-scroll** and saves changes to user settings.

```json
{
  "autoScrollEnabled": false
}
```